The Patching skill is Anthropic's open-source tool for patching, which is also available in Claude Security. As Anthropic describes it, Claude traces each finding to its root cause, locates sibling call sites that have the same flaw, and writes a minimal diff with a regression test for the team to review. Anthropic's stated rationale is that findings now arrive faster than teams can fix them.